# Self-Test: Five Questions on Claude Platform Workspaces

A workspace is a subdivision of a Claude Platform organization that separates projects, environments, or teams. Try each question before reading its answer.

**1. A request to create a workspace returns `400` with the message `Workspace limit reached`. What happened?**

The organization was already at its workspace maximum, which is 1,000 by default. If it needs a higher number, it contacts its account team.

**2. List Workspaces returns every workspace the team created but not the default workspace. Is something broken?**

No. The default workspace, which every organization has, is included only when the request passes `include_default=true`. It has a normal ID with the `wrkspc_` prefix, in the same format as `wrkspc_01JwQvzr7rXLA5AGx3HKfFUJ`, and Get Workspace accepts that ID.

**3. An admin wants to give a colleague the Workspace Billing role in one workspace. How is it assigned?**

It cannot be assigned manually. Workspace Billing, which allows viewing a workspace's billing information, is inherited from the organization billing role and from nowhere else.

**4. Which workspaces can apply a monthly spend limit to each individual user?**

Only one can: the Claude Code workspace, which Anthropic creates automatically for members who sign in to Claude Code with a Claude Console account.

**5. The Admin API shows a member's role as `workspace_restricted_developer`. Which role is this, and does it lock the member out of data?**

That value is the Workspace Limited Developer role. Its restrictions apply only to the Claude Console interface and help keep members from seeing session content by accident. They are not a security control: using an API key or `ant auth login`, this member has the same access as a Workspace Developer.